**Firewall ticket time. What does the Claude Enterprise MCP tunnel stack need from the network?**

It needs outbound connectivity. The tunnel stack is the set of containers you run in your own network to connect private MCP servers to claude.ai, and the network hosting it has to permit the connections that the stack opens outward.

The tunnel client, `tunnel-client`, connects out to Anthropic using a connect token and stays connected. When a member uses the connector, Claude's encrypted request passes through the tunnel client to `mcp-proxy`, which decrypts it, finds the route and forwards it to the MCP server. The response returns along the same path. If outbound traffic must pass through an HTTP forward proxy, the stack can reach Anthropic that way.